Long sessions often get shortened by the client: a rolling window truncates history, compaction keeps only the tail, or a second request produces a summary in the background that is swapped in later. Another pattern rewrites a pinned document on each turn. With Claude Mythos 5.2 or any Claude API model that has preserved thinking, each pattern edits earlier content and invalidates the `thinking` blocks that follow, again in every conversation that gets that far. Count the dropped blocks before choosing a response. The severity ranking places all four in Tier 3, recurring.